A normal tool loop on the Claude API samples the model again after every round of tool calls. The model asks for a call, your code runs it, and the result returns to the conversation before the model can ask for the next one. A job that pages through 20 results one after another therefore pays for 20 round trips, each with its own time to first token (TTFT), the wait before any response appears. The model also reads every result in full, even if it needs only their total.